# Design note: Cargo features for a Rust service on Claude

Our service uses the Anthropic Rust SDK, which is in beta. A Cargo feature is an optional part of the crate, enabled with `cargo add anthropic --features <feature>`. This note records which ones we enable and why.

**Tracing.** The service registers an OpenTelemetry tracer provider already. Enabling `opentelemetry-0_33` makes the SDK send that provider one span for every request.

**Tests.** The `test-util` feature supplies `anthropic::transport::mock::MockHttpClient`, a mock on which tests queue responses and afterwards inspect the recorded requests.

**Platforms.** The SDK ships a client per cloud platform. Each needs a feature turned on and a module imported from `anthropic::platforms`. We keep the full mapping here because feature and module names do not always match:

| Module to import | Feature to enable | Target |
| --- | --- | --- |
| `bedrock_mantle` | `bedrock` | Amazon Bedrock (`bedrock-mantle`) |
| `bedrock` | `bedrock` | Amazon Bedrock (`bedrock-runtime`) |
| `aws` | `aws` | Claude Platform on AWS |
| `vertex` | `vertex` | Claude Models on Google Cloud (Google managed) |
| `google_cloud` | `google-cloud` | Claude Models on Google Cloud (Anthropic managed) |
| `foundry` | `foundry` | Microsoft Foundry |

Moving between the two Bedrock clients changes the import and leaves the feature alone. Moving from Bedrock to Claude Platform on AWS requires the separate `aws` feature, and moving between the two Google Cloud offerings changes both feature and module.

**Decision.** The first deployment targets the Google managed offering, so we enable `vertex` and construct the client this way:

```rust
use anthropic::platforms::vertex;

let client = vertex::ClientBuilder::from_env()
    .region("global")
    .project("my-project")
    .build()?;
```